**Q: I keep a different `ANTHROPIC_API_KEY` exported in my shell profile for other projects. Which key will the Deal Desk app end up using?**

It uses the key in the app's `.env` file. In Anthropic's Deal Desk workshop on the Claude Managed Agents API, each of the two apps, `starter/` and `solution/`, reads its own `.env`. The `setup.sh` provisioning script syncs those files from the `.env` at the repo root. The module `lib/anthropic.ts` reads the `.env` file directly, so an `ANTHROPIC_API_KEY` exported in your shell won't shadow the value stored there.